The string identifying why a sign-out was refused, `error_code`, appears inside a typed object on each of the six sign-out errors of the beta organization Users API on the Claude platform. `"cannot_sign_out_self"` sits in `BetaCannotSignOutSelfErrorDetails`, `"cannot_sign_out_primary_owner"` in `BetaCannotSignOutPrimaryOwnerErrorDetails`, and `"cannot_sign_out_owner"` in `BetaCannotSignOutOwnerErrorDetails`. The field holding that object is called `details`.

```
details: BetaCannotSignOutSelfErrorDetails
  error_code: "cannot_sign_out_self"
```